**`cc-plugin-sec-default@builtin`**

`cc-plugin-sec-default@builtin` is the id under which Claude Code reads the options of its built-in guard, a policy mod (a plugin running code inside Claude Code) that loads ahead of mods users install. The options go in managed settings, inside `pluginConfigs`, under exactly this key. A shorter id, `sec-default@builtin`, works in `prependPlugins` as well, but `pluginConfigs` doesn't accept it.

```json
{
  "prependPlugins": ["acme-guard@acme-tools", "sec-default@builtin"],
  "pluginConfigs": {
    "cc-plugin-sec-default@builtin": {
      "options": { "allowManagedModsOnly": true }
    }
  }
}
```